**Deciding which of Claude's claims to check first**

Once Claude has produced an answer, the claims resting only on its general knowledge are the ones to verify first. You can ask Claude to mark those as "unsourced" and to back the rest with quoted passages and a link or page number:

```text
For each factual claim in your answer, tell me where it came from. Quote the exact passage from the source and include the link or page number. If a claim comes from your general knowledge, label it "unsourced" so I know what to check first.
```

This follow-up message is Claude Academy's example prompt for the practice it calls source grounding.